Threshold compaction on Claude Platform (beta), where the API summarizes older context partway through a request once a token threshold is reached, currently has two limitations. First, the model specified in the request also writes the summary, and no option exists to choose a different one, such as a cheaper model. Second, compaction might fail when the request defines `tools`, since the model occasionally calls a tool during summarization and the `compaction` block then has `content: null`.